**`depth` in List Memories**

`depth` is an optional numeric query parameter of the beta Claude API endpoint List Memories (`GET /v1/memory_stores/{memory_store_id}/memories`). It controls how far below `path_prefix`, the path filter, the listing reaches. The default, `0`, returns every memory below the prefix. The maximum, `1`, returns only direct children and groups deeper memories into `memory_prefix` items, which are directory markers.

```
GET /v1/memory_stores/{memory_store_id}/memories?path_prefix=/notes/&depth=1
```